**My prompts were tuned on Opus 4.x and Sonnet 4.6. Must I jump to a 5-series model to use the Console's Managed Agents builder?**

No. The Claude Console's builder for Claude Managed Agents supports 4.x Opus models and Sonnet 4.6 alongside the 5-series. The seven Opus models are `claude-opus-5-6`, `claude-opus-5-5`, `claude-opus-5`, `claude-opus-4-8`, `claude-opus-4-7`, `claude-opus-4-6` and `claude-opus-4-5-20251101`. The four Sonnet models are `claude-sonnet-5-6`, `claude-sonnet-5-5`, `claude-sonnet-5` and `claude-sonnet-4-6`.

Check your Opus version against that list: the supported 4.x IDs run from `claude-opus-4-5-20251101` to `claude-opus-4-8`. On the Sonnet side, `claude-sonnet-4-6` is the only 4.x entry. The builder is in beta on every model, these included.